A construction project coordinator keeps his schedules in Smartsheet and would like to check and change them while talking to Claude, without switching windows. The Smartsheet MCP Connector for Claude does this. A connector is an integration between Claude and another product, and this one lets users view, create and manage their Smartsheet work directly from a Claude conversation. It supports 36+ operations. Before trying it, the coordinator also wants to know how new it is and whether others use it. The connector launched in March 2026. According to Anthropic's Smartsheet case study, it recorded 1.76 million MCP tool calls in its first 30 days, and 1,400+ organizations used the integration during that time.